**When a call to the Claude API fails in Java, how can I pull out the error code and request ID for my logs without parsing the response myself?**

Read them from `AnthropicServiceException`. Version 3.5.0 of the Anthropic Java SDK, released on 2026-11-04, added six methods to that exception: `errorCode()`, `errorDetails()`, `type()`, `apiMessage()`, `requestId()` and `workspaceId()`.

```java
catch (AnthropicServiceException e) {
    System.err.println(e.errorCode());
    System.err.println(e.apiMessage());
    System.err.println(e.requestId());
}
```

That version also introduced error details types and new error type values. Check the SDK version in your build first, because the six methods arrived in 3.5.0 and earlier releases lack them. Version 3.5.0 changed some thrown classes as well: statuses 408, 409, 412, 413, 431 and 499 got their own exception classes and stopped throwing `UnexpectedStatusCodeException`.